**Q: If we get Legora through the Claude Marketplace, whose terms apply, and does Anthropic stand behind the product description?**

The provider's terms apply. The Claude Marketplace listing for Legora, a legal work platform powered by Claude, states that by purchasing, deploying, accessing, or using the product, you agree to comply with the provider's terms of service. You also agree to the terms of any applicable open source software licenses bundled with the product.

On the second point, the listing places responsibility for product descriptions and product content on providers. It adds: "Anthropic does not warrant provider content is accurate, complete, or error-free."